Getting started with running the Claude Managed Agents server on your own infrastructure takes one of two routes. If one of your Claude Console organizations already has access, sign in to the Claude Console and switch to it. Otherwise, a request for access to self-hosted Claude Managed Agents is needed, and it goes to your Anthropic account team.